**The Claude button at rest, under the pointer and under keyboard focus**

Claude Platform OAuth supplies one button design for both signing in with Claude and Linked billing. The service is a Beta Service: prerelease software that can change and might not be suitable for production use. The button's style sheet treats three properties differently as a user interacts with it.

The text never changes. A single rule covers `.claude-button` and its `:link`, `:visited`, `:hover`, `:focus` and `:active` states, setting `color: var(--claude-button-text)` and `text-decoration: none` in all of them. The lettering is weight 500 in the system's sans-serif font, with `letter-spacing: normal` and `text-transform: none`.

The background changes on hover. The light button moves from `#FFFFFF` to `#F5F4ED` behind `#141413` text. The dark button moves from `#141413` to `#262624` behind `#FAF9F5` text.

Visible focus adds an outline and a ring:

```css
.claude-button:focus-visible {
  outline: 2px solid var(--claude-button-text);
  outline-offset: 2px;
  box-shadow: 0 0 0 2px var(--claude-button-fill);
}
```

The outline is 2 pixels wide, takes the text color and sits 2 pixels away from the button. The ring around the button is also 2 pixels and takes the fill color. These focus measurements stay fixed when the button's font size changes.

One set of state rules serves both versions because the rules read CSS variables instead of literal colors. The `claude-button` class assigns the light values to `--claude-button-fill`, `--claude-button-fill-hover`, `--claude-button-text` and `--claude-button-border`. The `claude-button-dark` class contains only new values for those four variables. An element therefore needs `class="claude-button claude-button-dark"` to become the dark button, since the state rules are all attached to `claude-button`.